# Worked Example: A Modified System in the `/ai-inventory` Skill

This example follows one record through `/ai-inventory`, the EU AI Act per-system inventory skill in the ai-governance-legal plugin of Anthropic's claude-for-legal repository. The skill tracks each AI system's role (the organization's position toward it, such as provider or deployer) and its risk tier. These fields come from the skill's sample record:

```yaml
systems:
  - id: sys-001
    name: "Resume screening tool"
    role: deployer
    tier: high_risk
    obligations_assessed: false
    review_trigger: "on substantial modification or annually"
```

**1. The lawyer reports a change.** Suppose counsel says that sys-001 has been modified in a way that goes beyond configuration. The skill instructs Claude to flag this and prompt the user to re-run `/ai-inventory classify`. The reason is that modification can change role, so `deployer` may no longer be the right entry.

**2. The record is reclassified in the open.** The `classify <id>` argument runs the classification walk-through on an existing record. Claude may not do this silently: the user has to be able to see the walk-through, and Claude is barred from reading the system's description and assigning a classification automatically.

**3. The lawyer asks about obligations.** Counsel then asks what the organization's obligations are for sys-001. The inventory holds no hardcoded table mapping role and tier to obligations, and the skill tells Claude not to declare obligations from one. Claude is directed to do the analysis in conversation, tagged `[verify]`.

**4. A formal record is needed.** Anything that requires a formal record is routed to `/aia-generation`, written in full as `/ai-governance-legal:aia-generation`, which produces a full impact assessment.